Connector-provided skills carry two exceptions to customer-managed encryption key (CMEK) coverage on Claude Enterprise. The key encrypts chat content, skills and plugins included. Once an owner turns on skills from connectors, though, two records stay under Anthropic's key. One is each connector's cached skill list, which holds every skill's frontmatter (such as name and description) and the paths, sizes, and hashes of its files. The other is a user's saved **Always allow** choice, stored with the connector's ID and the skill's name and version.